**`/written-consent` in claude-for-legal told me "No precedent available" and stopped. My understanding is that any recent consent of ours will unblock it, even on an unrelated topic. Correct?**

Correct. The written-consent skill accepts any recent unanimous written consent (UWC) from the same company, in any category, pasted or uploaded. It extracts the format from that document and leaves the substance alone.

There is one other way forward, which is to tell Claude: "draft from a generic template anyway — I'll adjust the formalities myself". The skill requires that choice to be stated explicitly and will not infer it. It also warns users to pick it only if they know they will rework the resolution language, recital style and authorisation block by hand before circulation.